While tidying a repository, a developer at a solar-panel installer finds a Slack channel declared in Terraform. An admin had set the channel up with Claude earlier, and it was only imported afterward. He assumes that destroying the resource merely undoes the import.

It does much more. In Anthropic's Terraform provider, destroying an `anthropic_beta_claude_tag_slack_channel` resource removes the channel from Claude Tag, which governs Claude's behavior in Slack. (The Claude Tag API is in beta, for Claude Enterprise organizations only.) The removal deletes the channel's settings, sessions, memory, and other Claude Tag data. This holds even when Terraform didn't set the channel up, and it can't be undone.

Destroying the resource fits only when he wants the channel gone from Claude Tag. To drop it from Terraform and keep everything, he replaces the resource block with a `removed` block that sets `destroy = false`, then runs `terraform apply`.